Comparing `1.0.0` with `2025-06-18` for the same MCP server puts a valid semantic version against a non-semantic date. The recommended result is that `1.0.0`, the semantic one, ranks as later. This is the fourth and last version comparison rule that MCP Registry aggregators (services built on the registry's listings) SHOULD follow. The rule giving the later position to a version marked "latest" comes first in that list, and the registry applies that mark to any newly published version it cannot parse semantically. The registry is a preview, so data resets or breaking changes remain possible.